Parallel tool use in the Messages API on Claude Platform is a single Claude response that holds several `tool_use` blocks. A `tool_use` block is Claude's request to run one tool. Each block has its own `id`, and the response's `stop_reason` is `tool_use`. This response comes from a job-site check for Meridian, a fictional engineering consultancy, in a September 2026 demo on Claude Sonnet 5 (`claude-sonnet-5`):

```json
{
  "role": "assistant",
  "stop_reason": "tool_use",
  "content": [
    {"type": "tool_use", "id": "toolu_01", "name": "get_project_status",
     "input": {"job_number": "MEG-2026-0142"}},
    {"type": "tool_use", "id": "toolu_02", "name": "get_site_weather",
     "input": {"site": "Riverside"}},
    {"type": "tool_use", "id": "toolu_03", "name": "get_permit_state",
     "input": {"permit_id": "P-88213"}}
  ]
}
```